A debate coach has a sentence from an opposing team's brief that bundles a date, a percentage and a cause into one line. One part may be right while another is wrong, and one word could be read two ways. He needs the sentence pulled apart before anyone calls it true or false.

That is the first step of the `/fact-check` command in the research agent of Anthropic's claude-agent-sdk-demos repository. The step is called claim decomposition, and it gives Claude three instructions: break the claim into verifiable components, identify the key facts that need checking, and note any ambiguities in the claim.

This step matters for what follows, because the command's later source search and verification assessment are both carried out component by component. He passes the whole sentence to `/fact-check <claim>`, and the prompt asks for the splitting first.